**I want to control which tools our plugin's MCP server is allowed to use, so I figured I'd add a toolPolicy right next to the server entry. That's the place for it, yes?**

No. For a plugin deployed through the system-wide `org-plugins/` directory in Claude Desktop on 3P, the `.mcp.json` file lists the plugin's MCP servers by name, but it can't set a `toolPolicy`. Tool permissions for those servers have to be set in your managed configuration instead. Keep `.mcp.json` to the server definitions themselves, such as `type` and `url` for a remote server or `command` for a local one, and put the permission rules in the managed configuration.